**Q: How can I tell whether Anthropic is successfully fetching my federation issuer's keys?**

Read the three fields inside `poll_status`, which the Anthropic Terraform provider's `anthropic_federation_issuers` data source returns as the live state of Anthropic's JWKS (JSON Web Key Set) polling for an issuer.

- `consecutive_failures` (Number) counts consecutive fetch failures since the last success.
- `last_fetched_at` (String) tells you when the last successful fetch completed.
- `next_poll_at` (String) tells you when the next fetch is scheduled, and it is null if polling is paused.

The whole `poll_status` attribute is typically null for inline-key issuers, when status is temporarily unavailable, or before polling has started.

```hcl
data "anthropic_federation_issuers" "all" {}

output "polling" {
  value = data.anthropic_federation_issuers.all.items[*].poll_status
}
```